If a backend wants to tag each incoming Claude Managed Agents session notification with its owner before fetching anything, the webhook body already supplies what it needs. Within the nested `data` object, one field gives the organization and another gives the workspace that the session belongs to, next to the session's own ID and the event type:

```json
"data": {
  "type": "session.status_idled",
  "id": "session_01XYZ...",
  "session_id": "session_01XYZ...",
  "organization_id": "8a3d2f1e-...",
  "workspace_id": "c7b0e4d9-..."
}
```

Those two fields are `organization_id` and `workspace_id`. The `id` shown with them is deprecated.